**`tool_search_tool_regex_20251119` in a tools list**

`tool_search_tool_regex_20251119` is the `type` value that adds the tool search tool to a Claude API request, with the name `tool_search_tool_regex`. The pattern puts that entry in the `tools` list, leaves a small always-on set of tools unchanged, and adds `"defer_loading": True` to all the others so that they stay out of the prefix until needed. In this Python example, `tools_full` is the complete list of your tool definitions:

```python
tool_search = {"type": "tool_search_tool_regex_20251119", "name": "tool_search_tool_regex"}
always_on = {"get_claim", "approve_claim", "deny_claim", "route_to_supervisor", "refer_to_siu"}
deferred_tools = [tool_search] + [
    ({**t, "defer_loading": True} if t["name"] not in always_on else t) for t in tools_full
]
```